# Test plan: error handling in a Python client for Claude Tag Bundles

This plan covers a client of the Claude Tag API, a beta for Claude Enterprise organizations. Tests feed parsed error bodies to this helper, which returns the code and the value that the error points to:

```python
DETAIL_FIELD = {
    "repository_read_only": "repositories",
    "repository_writable": "repositories",
    "repository_renamed": "current_names",
    "plugin_not_available": "plugin_ids",
    "credential_already_exists": "credential_id",
    "credential_host_in_use": "credential_id",
}

def offending(body):
    details = body["error"].get("details", {})
    code = details.get("error_code")
    return code, details.get(DETAIL_FIELD.get(code))
```

| Case | Status and code | Expected behavior |
|---|---|---|
| Add a plugin seconds after uploading it | `400` `plugin_not_available` | Retry once the content scan has finished |
| Add an older plugin that's refused | `400` `plugin_not_available` | Show each ID for checking against the conditions for adding plugins |
| Add a repository by its former name | `400` `repository_renamed` | Swap in the current name and resend the list |
| Add a credential, result unconfirmed | `503` `create_outcome_unknown` | Resend the request |
| Resent add meets a duplicate | `409` `credential_already_exists` | Take no further action, since the match is usually the first request's credential |
| First add meets a duplicate | `409` `credential_already_exists` | Read the match before any change, since it may hold another person's unrecoverable secret |
| Host covered by a read-only credential | `409` `credential_host_in_use` | Report the conflicting credential's ID |
| Update without a secret that widens matching or changes another `auth` field | `400` `credential_auth_required` | Resend with the secret in `auth` |

A duplicate means another credential in the Bundle with identical `allowed_hosts` and `path_prefixes`. One more assertion belongs in the suite: among credential error codes, only the two shown use `409`, only `create_outcome_unknown` uses `503`, and the rest use `400`.